An insurance company's internal package server has a certificate from the company's own certificate authority. Luis, who supports the developers, wants Claude Code sessions to fetch packages from it. Those sessions connect through a self-hosted Agent Proxy, the HTTPS proxy for runners and sessions.

The proxy verifies the hosts that sessions call against the trusted certificates of its own machine, so that machine is where the private CA has to be trusted. Luis adds the CA's certificate to the trust store of the proxy's machine, then restarts the proxy. If the proxy runs as a pod, the private CA goes into the image's trust store.

He keeps the restart short: when the proxy stays down longer than a runner's lease, the runner can exit and interrupt its sessions.